**How `drop_block_probe.py` keeps tools from firing**

`drop_block_probe.py`, the Python script that replays captured Claude API Messages requests to test preserved thinking on models such as Claude Fable 5.2, sets `tool_choice` to `none` on each request that declares tools. The risk it removes is on the server side: web search, code execution and MCP connectors would run again at the API if the model called them. An application's own tools are a different case, because a replay never executes them; the capture already contains their results.